# The `model-check` Command in the Claude Cookbooks Repository

The Claude Cookbooks, kept on GitHub as anthropics/claude-cookbooks, collect code and guides that help developers build with Claude. The repository also holds a Claude command, a Markdown file of instructions for Claude to follow, at `.claude/commands/model-check.md`. Its job is to look at the changed files of a pull request and validate their Claude model usage against the current public models. The front matter at the top of the file states that purpose and sets the tools the command may use:

```yaml
---
allowed-tools: Bash(gh pr comment:*),Bash(gh pr diff:*),Bash(gh pr view:*)
description: Validate Claude model usage against current public models
---
```

All three entries under `allowed-tools` are Bash patterns for `gh`, the GitHub command-line tool, and all three concern pull requests: one for commenting, one for showing a diff and one for viewing a pull request.

A second boundary applies to what gets read. The command opens with a notice marked IMPORTANT: "Only review the files explicitly listed in the prompt above. Do not search for or review additional files." The prompt therefore fixes the scope of the review, and Claude is not to widen it by looking through the rest of the repository.

The output is also specified. Claude is asked for clear, actionable feedback on any issues it finds, and it must deliver that feedback as a comment on the pull request, using this command:

```bash
gh pr comment $PR_NUMBER --body "your findings"
```

That closing instruction, also marked IMPORTANT, matches the `Bash(gh pr comment:*)` pattern in the allowed tools.